`between_tools` is a `thinking` type on the Claude API that only Claude Sonnet 5.5 accepts, where it serves to turn thinking off:

```json
{"thinking": {"type": "between_tools"}}
```

It is valid at effort `high` or below. Sending it to any other model returns a 400, and so does sending it to Claude Sonnet 5.5 at effort `xhigh` or `max`. In those cases, omit the `thinking` parameter.